**How payer-supplied exclusions resolve beside the OIG and CMS lists**

Payer-supplied exclusion and credentialing rows can be resolved next to the OIG and CMS lists in the anthropics/healthcare fraud-detection skill because `source-row.js` bypasses the public `reference.duckdb` for D3 and D10 rows. It reads the Maps `ctx.leie` and `ctx.revoked` instead. That treatment applies to the NPI-keyed tables `leie` and `revoked_providers`; tables keyed by real HCPCS/ICD-10 codes, namely mue, ptp, pfs, aoc and coverage, come directly from DuckDB. The payer's rows reach those Maps when `buildContext()` merges in the `*_overlay` tables of `corpus.duckdb`.